**`AUTHRET_JWTTOKENWRONG` and `AUTHRET_JWTTOKENEXPIRED`**

`AUTHRET_JWTTOKENWRONG` and `AUTHRET_JWTTOKENEXPIRED` are two token-related entries in the Zoom plugin's table of `AuthResult` codes, the outcomes of Zoom Windows SDK authentication. `AUTHRET_JWTTOKENWRONG` has code 3 and means the JWT (JSON Web Token) is invalid; the listed solution is to regenerate the token. `AUTHRET_JWTTOKENEXPIRED` has code 10 and means the JWT has expired; the listed solution is to generate a fresh token.